A security analyst has just joined a university's network team. He needs to learn what earlier attack simulations turned up, start a fresh one, and find out whether the repairs his predecessor made really worked. The Horizon3 NodeZero plugin for Claude covers all three jobs. First, it lets users search and analyze previous pentest results, where a pentest (penetration test) is an authorized simulated attack that looks for weaknesses. That gives him the history. Second, it lets users launch NodeZero autonomous pentests, so he can get a current picture. Third, it lets users verify remediations, meaning the fixes applied to the weaknesses that were found. He can take these in the order his question demands: review past results, launch a new pentest, then verify the fixes. He gets the plugin through "Add to Claude" on its Claude marketplace listing.